**Reading a JSON object whose `type` is `"work"`**

A body with `"type": "work"` and `"state": "queued"` describes a work item, a unit of work in a self-hosted environment. Alongside those two fields sit the item's `id`, its `environment_id`, a `secret`, a `metadata` object of key-value pairs such as `"foo": "string"`, and a nested `data` object with an `id` and a `type` such as `"session"`. That is the example 200 response of the Claude API's beta Get Work Item endpoint, `GET /v1/environments/{environment_id}/work/{work_id}`.